Video Merger, a Claude marketplace plugin that joins 2 to 10 MegaScenes library videos into one MP4, delivers its result in two ways. It saves the merged MP4 back to the user's MegaScenes library, the same library that the input videos came from. It also provides a download link for the merged file.